To dodge a `ValueError` on long requests to Claude, a podcast studio's Python tool splits each episode script into small pieces and stitches them together. The seams show, and the developer wants a single large request again.

That error is the Claude API Python SDK refusing a non-streaming request with a large `max_tokens` that it estimates will exceed about 10 minutes, since idle connections drop. Three changes suppress the guard:

1. Pass `stream=True` to `client.messages.create()`, which gives a raw event iterator with no final-message accumulation.
2. Use `client.messages.stream()`, the recommended helper, which accumulates the message.
3. Explicitly override `timeout`.

The studio wants the finished script, so the second option fits:

```python
with client.messages.stream(
    model="claude-opus-5-6",
    max_tokens=64000,
    messages=[{"role": "user", "content": "Write a full episode script about tides"}]
) as stream:
    script = stream.get_final_message()
```